Input and output types for Claude Fable 5 are listed as "Text and images → text": a request may contain both text and images, and the reply is text. The model has two cutoff dates as well, and both are January 2026. One is the training data cutoff. The other is the reliable knowledge cutoff, defined as the date through which the model's knowledge is most extensive and reliable.